Looking up an issue, changing a ticket, reviewing an enhancement or querying customer data are all jobs that Claude can do inside a DevRev workspace. The means for this is the DevRev plugin from the Claude marketplace on claude.com, whose listing says that it queries and updates issues, tickets, enhancements and customer data. The plugin is therefore not limited to reading.